The root reference `"$ref": "#"` points back to the top of a schema. In Claude structured outputs, the API accepts it outside `$defs` and `definitions`, yet recursive schemas remain unsupported, and recursion through `$defs` or `definitions` returns a 400 error. Return a tree as a flat array in which each item names its parent:

```json
{
  "type": "array",
  "items": {
    "type": "object",
    "properties": {
      "category": { "type": "string" },
      "parent": { "type": ["string", "null"] }
    },
    "required": ["category", "parent"],
    "additionalProperties": false
  }
}
```

Some rules differ on Claude 5.5 and earlier models.